A backend developer named Sofia built her company's Claude gateway to validate requests as an OAuth resource server, so it expects tokens addressed to itself. Users finish signing in, yet the tokens that arrive are addressed to the desktop app's registration.

The cause is a default. In Claude Desktop on 3P, the `bearerTokenType` attribute of `inferenceGatewayOidc` chooses which token is sent as the bearer. It defaults to `id_token`, and an ID token's audience (`aud`) is the `clientId` of the desktop app registration.

For a gateway, proxy or server that validates as an OAuth resource server, Sofia picks the other value:

```json
{
  "clientId": "<client-id>",
  "issuer": "https://idp.example.com",
  "bearerTokenType": "access_token"
}
```

An access token's audience must be her gateway, proxy or server, so she also adds its API scope to `scopes`.